A first-grade teacher wants an addition and subtraction story-problem lesson that goes beyond asking how many there are at the end. Her school does not use Illustrative Mathematics (IM).

For K–2 lessons that are not IM-confirmed, the math reference of Anthropic's `k12-lesson-plan-creation` skill follows an approach it labels CGI. The Explore phase must include at least one start-unknown problem and one change-unknown problem, in which the missing quantity is the starting amount or the change. For add/subtract story-problem standards, the set spans all four situation types: add-to, take-from, put-together/take-apart and compare. The exit ticket must target start-unknown or change-unknown.

No strategy is modeled before students make an attempt. The visual model that students use (tape diagram, number bond or drawing) appears in the materials themselves, on the worksheet or anchor chart, and not as an offer.